**Q: Which scopes should I tick on a Console Admin API key, and what can it call?**

There's nothing to tick: a Console Admin API key has no scopes to choose. It manages the Claude Console organization where it was created, and a program holding it can call these APIs:

- **Admin API:** manage members, invites, workspaces and Developer API keys. By default, sensitive actions such as inviting members need an `org:admin` token.
- **Usage and Cost Analytics API:** report token usage and cost.
- **Usage and Cost API (legacy):** report usage and cost.
- **Rate Limits API:** read organization rate limits and set workspace limits.
- **Claude Code Analytics API:** report on Claude Code productivity.
- **Compliance API Activity Feed:** read organization-wide activity events, provided the Compliance API was enabled before the key was created.